**How many handlers does Continue with Claude need?**

One is enough. The **Continue with Claude** dialog box (beta) can show up in more than one place, yet the developer's authorization server sees an identical request from all of them. In that request, Claude is the party asking, and what it wants is access to the account the person holds with the developer. Of the two nested requests in connector sign-up, this is the outer one, known as Claude's request.